# Planning Checklist: A Multi-Day Agent on the Claude Platform

A team scoping an autonomous project that runs for several days on Anthropic's Claude Platform can review the following items.

**Model.** Anthropic lists multi-day autonomous projects, along with expert-level work for frontier research, under Claude Fable 5.1, which it describes as next generation intelligence for long-running agents.

**Budget.** Fable 5.1 input costs $10 / MTok (per million tokens) and output costs $50 / MTok. With prompt caching at the 5-minute TTL, writes cost $12.50 / MTok and reads cost $0.25 / MTok.

**Access to systems.** The Model Context Protocol (MCP), the open standard for AI integrations, connects Claude to the team's tools and data. Where an application has no API, computer use lets Claude see and operate a browser or desktop to automate the work.

**Procedures.** Skills, either pre-built or customized, teach Claude the team's expertise, procedures and best practices.

**Continuity.** Memory stores allow an agent to remember across sessions, with the memory files held on the customer's own infrastructure. Anthropic also says that state persists automatically for long-running agents.

**Security.** According to Anthropic, encryption is built in and credentials are kept out of the sandbox.

**Oversight.** Session tracing keeps a record of what every agent did and why. Built-in analytics are provided to improve agent performance.

**Future models.** Anthropic says the underlying harness is optimized for Claude, and that agents improve as the model improves.